An old browser-based trivia game reads its login token straight out of the text after the `#` in the return URL. Its developer hopes to reuse that code for players with Claude accounts.

The code needs rework. The discovery document for signing in with Claude (beta), which publishes the service's configuration, lists these values:

```
response_types_supported                        code
response_modes_supported                        query
grant_types_supported                           authorization_code, refresh_token
code_challenge_methods_supported                S256
authorization_response_iss_parameter_supported  true
```

The only response type is `code`, and the only response mode is `query`, so the game has to read a code from the query string instead of a token from the fragment. It then uses the `authorization_code` grant at the token endpoint, and `refresh_token` is the one other grant. `S256` is the sole code challenge method. The final line says that the `iss` parameter on authorization responses is supported.